**Q: The `uplifting-biomolecular-modeling` release is Apache-2.0, so the tools and their weights all come under that one licence. Or am I missing something?**

Apache-2.0 covers only the kit code in Anthropic's release of accelerated builds. Each upstream tool keeps its own licence, and you will find it in that kit's folder.

Model weights are a separate matter again, because they are not part of the release at all. They come from their providers, under the providers' own terms, and each kit's `STOCK.md` file names those terms. Anthropic's Binder Gauntlet guide, which uses these kits for miniprotein binder design, advises checking each upstream licence as you would for the tool itself and recording the builds you use in your run notes.